A freelance designer scripting a slide deck for a bakery chain notices that the headings and body text use the chosen typefaces, but every chart label shows up in Arial.

The pptx skill in Anthropic's anthropics/skills repository explains this. A structured deck (one built on a theme, layouts, placeholders and sections) starts with a theme object whose colors are written in hex:

```js
const THEME = { name, headFontFace, bodyFontFace, colors: { dk1, lt1, dk2, lt2, accent1 … accent6, hlink, folHlink } }
```

In pptxgenjs, `pres.theme` takes the two fonts and nothing else. After that, no font should be named: titles get the heading font and other text gets the body font. Chart text is the exception, because pptxgenjs hard-codes it as Arial. The designer fixes the labels by setting the chart's `*FontFace` options to `"+mn-lt"`, the theme body font. The heading font is `"+mj-lt"`.